**Q: I've built API integrations for years and want to know how deep the Claude Academy Vertex AI course goes on tools. Only a single function call, or more?**

It goes well past a single call. The "Tool use with Claude" module of "Claude with Google Cloud's Vertex AI" covers the basics first: tool functions, tool schemas, handling message blocks and sending tool results. Next come multi-turn conversations with tools, including a lesson on implementing multiple turns, and then using multiple tools. The later lessons each take a specific topic: the batch tool, tools for structured data, the text edit tool and the web search tool. A quiz on tool use with Claude completes the module.